**We're multi-cloud, Foundry included. Can every deployment of Claude Fable 5.1 opt in to the preserved thinking controls?**

Do not count on Foundry, where availability is unconfirmed. Preserved thinking is the Claude Fable 5.1 behavior in which editing earlier turns of a conversation invalidates thinking blocks, and the opt-in controls for it are in beta. That beta is available on four platforms: the Claude API, Claude Platform on AWS, Bedrock and Vertex. Deployments of `claude-fable-5-1` on those four can opt in. For the Foundry deployment, verify support first, and avoid a shared design that depends on the controls being present everywhere.